At an online retailer, security software on the Linux servers stops programs from opening `~/.aws`. A systems administrator has just placed an AWS profile there so that developers' Claude Desktop sessions over SSH can reach Amazon Bedrock.

The restriction gets in the way. In a Claude Desktop SSH remote session on Amazon Bedrock, Claude Code runs on the host as the user and must be able to read the AWS files that hold the profile.

The administrator should take the matter to the security team and agree on one of two outcomes: an exception for `~/.aws`, or another folder for the files. Another folder is set with `inferenceBedrockAwsDir`, which applies to both the host and the device. Host-profile sign-in needs Claude Desktop 7.37095.0 or later and a Linux or macOS host.